The prompt behind Adam Ward's weekly sales digest at Anthropic, which he built with Claude Code, is a markdown file. His colleagues run that file for their own segments. As Ward, a field marketer, described in an article on August 24, 2026, the team started from a shared Google Doc and moved to GitHub once more people needed to edit it.